An entity, customer or account name, the wallets or exchange accounts that are already prepared (a file, a list, etc.), and any target date for the onboarding: these are what a user is asked for at the start of a full TRES Finance onboarding. Claude is instructed to put these questions as ordinary chat text rather than through forms. The instruction is part of tres-onboarding, a skill of the TRES Finance plugin for Claude Code.